**Q: I'm logging HTTP traffic from the Anthropic Rust SDK and expected a PATCH when changing a user profile. Which requests do the user profile methods make?**

An update goes out as a POST. `client.user_profiles().update(UserProfileUpdateParams)` sends `POST /v1/user_profiles/{user_profile_id}` and returns a `UserProfile`. Two other methods return that same type: `create(UserProfileCreateParams)`, which sends `POST /v1/user_profiles`, and `retrieve(UserProfileRetrieveParams)`, which sends `GET /v1/user_profiles/{user_profile_id}`. In your logs, the ID in the path is what separates an update from a create. The accessor also has `list(UserProfileListParams)`, sending `GET /v1/user_profiles` and returning `Page<UserProfile>`, and `delete(UserProfileDeleteParams)`, sending `DELETE /v1/user_profiles/{user_profile_id}` and returning `DeletedUserProfile`.